**Projects** work in every conversation in unified Claude, the experience in which chat and Claude Cowork share one conversation. A project can move from your computer to your Claude account. When that happens, a copy of the project's memory moves with it, on the condition that memory is turned on. Some things stay on your computer after the move.